Pasting very long text as arguments in Claude Code can keep a skill or command from running. The fix is to pass a file path in place of the text: write the text to a file first, and use `/clear` before retrying, since the paste otherwise remains part of the conversation. Prompt hooks and agent hooks fall under the same ceiling as skills and commands. Claude Code reports any of these cases with a message containing `more than 4,000,000 characters`.